An acquirer is looking at a family-owned business that rents its building from the founder at a high price, pays management fees to the founder's other company and covers some of the owner's personal bills. He needs to see costs as they would be at ordinary prices. The datapack-builder skill, included in the investment-banking plugin of Anthropic's financial-services GitHub repository, treats these as related party adjustments to EBITDA (earnings before interest, taxes, depreciation and amortization).

Above-market related party expenses, such as rent and management fees, are normalized by adjusting them to market rates with supporting documentation. The market rate comparison itself must be documented. Personal expenses run through the business are removed.